Rules for interaction are explicit instructions that a role prompt can give Claude about how its persona should behave. In Anthropic's AcmeBot example, an enterprise chatbot for the company AcmeTechCo, the user turn contains three of them:

```text
Your rules for interaction are:
    - Always reference AcmeTechCo standards or industry best practices
    - If unsure, ask for clarification before proceeding
    - Never disclose confidential AcmeTechCo information.
```

They cover what to cite, what to do when uncertain, and what to withhold.